The Zoom Video SDK for Linux does more than join and leave video SDK sessions. According to the Zoom plugin's `video-sdk/linux` skill in Anthropic's knowledge-work-plugins repository, it also records sessions to Zoom cloud, streams live to RTMP endpoints such as YouTube, and provides in-session chat and command channels. It offers live transcription (real-time speech-to-text), subsessions (breakout room support), collaborative whiteboard features and annotations on screen shares.